**I got a date wrong in a Tumblr post last week and want to own up to it properly. Can the Tumblr Posts Skills plugin for Claude help with the wording?**

The skill that fits is tumblr-correction-review, part of Tumblr Posts Skills - Automations.app, which is a plugin in the Claude marketplace on claude.com. Per the plugin's listing, it drafts accurate Tumblr corrections, clarification posts and community notices. The listing also names three elements that these drafts carry: transparent attribution, dates and next actions. A wrong date falls under corrections. The same skill is the one to use for a post that clarifies something unclear or for a notice addressed to a community.